Getting ready to be called on in tomorrow's class means predicting the professor's questions and drilling them, which Anthropic's law-student plugin does through `/law-student:cold-call-prep`. Subject-by-subject cards that move up or down Leitner buckets from one session to the next come from `/law-student:flashcards`. For bar practice aimed at the subjects on the student's weak list, in MBE or essay form, the command is `/law-student:bar-prep-questions`. The plugin, kept in the claude-for-legal repository, presents these in the capability list it offers after setup.